A wedding-planning service has a Claude agent that drafts seating charts. It looks up the guest list repeatedly, reasons at length, and double-checks every table, even for a party of twenty. The developer considers stripping out tools to make it stop.

The Claude API has a direct control for this: the effort parameter. It governs three things at once: how much the model thinks, how much it calls tools, and how much it verifies its own work. A lower level usually costs less per task and is often faster.

The price is accuracy, and the size of that loss depends on both the task and the model. The developer should run two or three levels, such as `low`, `medium` and `high`, on real seating requests, each level in a separate session, and compare. The default level on the Messages API differs by model, so he checks where his model starts.